**Seeing the whole pay run before saying yes**

Before she signs off on Friday's pay, a dental office owner named Helen wants one view showing what each staff member will receive and how much money the practice needs on hand.

Anthropic's small-business plugin provides this through its payroll-prep skill, which has Claude present a run sheet ahead of approval. The run sheet goes person by person. Each entry shows hours by type, gross pay and every flag attached to the person it belongs to, where a flag marks something that looks wrong, such as a missing clock-out.

The totals come after the people: total hours, total gross, employer taxes and contributions if available, total cash needed and the pay date. Helen can read a hygienist's hours with any flag beside them, then check the cash figure and pay date at the bottom.